**Q: What does an agent need switched on before it can touch its own memories in Claude Managed Agents?**

The agent toolset, enabled when you create the agent. A memory store (beta) is a set of text documents that persists across sessions, and once attached to a session it shows up as a directory in that session's sandbox. The agent reads and writes that directory with the ordinary file tools it uses everywhere else on the filesystem, and those interactions require the agent toolset.

Amazon Bedrock is the exception to this picture. No directory is mounted in the sandbox there, and the agent reaches the store through memory tools that the service runs.